"I dropped the field it complained about, and now it says the field is required." That message came from an engineer on a museum audio-guide app whose first attempt to connect a bucket to a Claude workspace was refused, and whose trimmed second attempt failed differently.

The engineer is using the Admin API attach request for customer-owned storage under Enterprise Frontier Safeguards (beta). After a bucket is refused in `transcripts_storage`, sending the request again without that field is a valid thing to try, and when Anthropic accepts it only `safeguards_storage` is attached. Here it returned `transcripts_storage_required` instead, so leaving the field out isn't an option for this request.

Two paths remain. The engineer can put a bucket in `transcripts_storage` that is able to receive Transcripts and Safety Cases, or can contact the company's Anthropic account team.